Picture an invoice pipeline in which Claude reads a document and the next function looks up a `total` field in the answer. If Claude leaves that one field out, the function can fail. Claude Platform addresses this by letting the developer send a specific schema that responses follow, so the code knows what it will be parsing, with mismatches limited to rare cases. This capability is named structured outputs, and `claude-opus-5-6` is among the models that support it.